**Briefing: monitoring, incident and CI/CD connectors in the Engineering plugin**

*Subject.* The Engineering plugin in the anthropics/knowledge-work-plugins repository offers commands such as `/incident`, which runs an incident response workflow, and `/deploy-checklist`, a pre-deployment checklist. All of its commands work standalone and can also use MCP connectors. Three of its connector categories concern running and shipping software.

*Monitoring.* Plugin files call this category `~~monitoring`. A Datadog MCP server is included. New Relic, Grafana and Splunk are the other products listed for it.

*Incident management.* The placeholder is `~~incident management`, and the included server is PagerDuty. Teams on a different product will find Opsgenie, Incident.io and FireHydrant named as other options.

*CI/CD.* For `~~CI/CD` the plugin includes no MCP server, and no other category in the plugin is in that position. CircleCI, GitHub Actions, Jenkins and BuildKite are listed as options for the user to connect.

*Why substitution is possible.* According to the plugin's CONNECTORS.md, plugins are tool-agnostic: they describe workflows by category, such as source control, CI/CD or monitoring, and not by specific product. The `.mcp.json` file pre-configures specific MCP servers, yet any MCP server in the category works. A Splunk server can therefore take the monitoring role in place of Datadog, and a FireHydrant server can take the incident management role in place of PagerDuty.

*What to check.* A team on Datadog and PagerDuty has included servers for both. Every team that wants its CI/CD system connected has to supply that server, whichever product it uses.